The database table behind a recruiting agency's internal portal has a single column for "channel ID", filled with values copied from Slack. Now the portal must edit Claude's behavior in those channels, and the developer is unsure the column is enough.

A second column is needed. The Claude Tag API, a beta for Claude Enterprise organizations that manages Claude in Slack, returns each channel as an object with its own identifier (excerpt):

```json
{
  "type": "slack_channel",
  "id": "slch_011CZkZmRt4vNq8sHbYw2KdX",
  "slack": {
    "workspace_id": "T01ABCD2EFG",
    "channel_id": "C05HJKL6MNP"
  }
}
```

To change Claude Tag settings, send the `id` that begins with `slch_`, not Slack's `channel_id`. Slack's IDs go into the request that sets up the channel, and the portal should save the `slch_` value from that response for later changes.